`.addUserMessageOfContentBlockParams(...)` adds a user message made of content blocks, and it is how the Claude Java SDK sends a document to the Claude API. It expects a list of `ContentBlockParam` items. A `DocumentBlockParam` (`doc` below) is therefore wrapped with `ContentBlockParam.ofDocument()` first, and an accompanying `TextBlockParam` is wrapped with `ContentBlockParam.ofText()`.

```java
import com.anthropic.models.messages.ContentBlockParam;
import com.anthropic.models.messages.TextBlockParam;

.addUserMessageOfContentBlockParams(List.of(
    ContentBlockParam.ofDocument(doc),
    ContentBlockParam.ofText(TextBlockParam.builder().text("Summarize this").build())))
```